**Why an unattended SSH task can pause or end**

A task left running on a dev box or cloud VM through Claude Desktop may be found waiting or stopped when you return. One cause is authentication. For users with a Claude account, Desktop is what signs Claude Code in on the remote machine, and that login lasts a limited time. A task in a Claude Desktop SSH session waits or stops at the point where the remote machine's sign-in expires.